An event is the unit of communication in Claude Managed Agents, which is in beta. An application works with a session in three ways, all based on events. It opens the session event stream to follow the session. It sends events to direct the agent, and this includes interrupting or redirecting the session while it is still running. It also answers the session when the session pauses for input.